Automatic recovery from an ended server-side conversation depends on having the full history at hand. The SDK offers an object that retains that history, assembles every request, attaches the `message-threads-2026-08-12` beta header, and resends everything when the Claude Messages API can't continue. One limit matters: the history sits in memory and lasts only as long as the object does. A conversation that must survive past the end of your process needs a copy stored by you. The object is the thread helper for message threads (beta).